MCP elicitation requests are the forms or links that a Model Context Protocol (MCP) server uses to ask the user for input partway through a call. In the Claude Code terminal, these requests appear on their own when a server sends them, according to Anthropic's Claude changelog. The changelog points to the elicitation request docs for how to answer them.